Someone who wants to edit Tella videos with Claude can find a plugin for that purpose in the Claude marketplace. The listing says it supplies two pieces, a connection to the Tella MCP server and added skills for video work. That plugin is named Tella, and its page sits at claude.com/marketplace/plugins/tella among the marketplace's plugin listings.